**Does Claude's script get a ready-made Python list back when my database tool returns rows?**

It gets a string. With programmatic tool calling on the Claude API (code execution tool `code_execution_20260120` or later), each tool that Claude's code may call is exposed as a function whose input is a single dict of arguments. The return value is the text of the `tool_result` your application sent. When the code needs structured data, it parses that text itself:

```python
rows = json.loads(await query_database({"sql": "<sql>"}))
```

In this line, `{"sql": "<sql>"}` is the one dict argument, the awaited call yields your `tool_result` text, and `json.loads` converts it into the rows the script then works with.